While testing a virtual workshop app on Windows, a QA engineer watches several participants click to agree to being recorded and wants the console to show who agreed. The Zoom Video SDK for Windows reports this through `onUserRecordingConsent(IZoomVideoSDKUser* user)`, a callback on the delegate, which is the class derived from `IZoomVideoSDKDelegate` that receives session events. Its argument is the user who gave recording consent.

The cloud recording example in the Zoom plugin overrides the callback and logs the person's name. It gets the name from `user->getUserName()` and writes it to the wide-character stream `std::wcout`:

```cpp
void onUserRecordingConsent(IZoomVideoSDKUser* user) override {
    std::wcout << L"User gave recording consent: "
               << user->getUserName() << std::endl;
}
```

With this override in the delegate, the engineer sees a line naming the consenting user when the callback fires.